At a zoo, the education team's Claude charges include a week of gift-shop copywriting, and the developer files it as a reporting bug. Someone had simply written the copy inside the education team's claude.ai project.

The Usage and Cost Analytics API reported what it was given. Projects and project tags, the labels such as `cost_code` that an organization puts on projects, are self-reported: people pick the project where they work, and people pick the tags on that project. Claude does not check whether the work belongs to the project or the tag it lands under.

A chargeback tool built on these reports should present its lines as spend that staff placed under a project, and any review of whether the placement was right has to come from the zoo itself. Project and tag grouping is in beta, for Claude Enterprise organizations with access to project tags.